An agent that Chiara Demir runs for market research holds long conversations and sometimes needs to search the web. Before she switches it to a different Claude model, she wants a startup check instead of finding out halfway through a run that something her agent relies on is missing.

The Claude API's beta Get a Model endpoint, `GET /v1/models/{model_id}`, exposes what she needs inside `capabilities`. In its example response, `context_management` lists `clear_thinking_20251015`, `clear_tool_uses_20250919` and `compact_20260112`. The `compaction` object lists `summarize`. The `server_tools` object lists `code_execution` and `web_search`. Every one of these entries has a `supported` flag, and each parent object has one as well.

Chiara's check reads, for example, `capabilities.server_tools.web_search.supported` and `capabilities.compaction.summarize.supported`, and stops the agent with a clear message when a needed flag is not true.